The Microsoft Entra tenant requirement of Claude's Microsoft 365 connector applies to work or school accounts on every Claude plan. Anyone connecting such an account must authenticate with a Microsoft 365 account tied to a Microsoft Entra tenant, the organization's identity directory. In addition, a Microsoft Entra Global Administrator has to complete a one-time consent process, and nobody in that tenant can connect until it is done.